# Decision guide: which Claude Code check fits the thing you want to test

Claude Code 2.1.283 (September 25, 2026) added or changed three checks with different targets. Choose by what you are examining.

| You want to examine | Use | Condition |
|---|---|---|
| CLAUDE.md files, skills, agents and commands | `/doctor prompt-audit` | Also runs as `/checkup prompt-audit` |
| A plugin | `claude plugin eval` | Needs git 2.31 or later when git is installed |
| A Claude apps gateway deployment under load | `load_test_mode` block | Opt-in, in the gateway config |

**Your instructions may be dated.** Pick `/doctor prompt-audit`. Added in 2.1.283, it looks through CLAUDE.md files, skills, agents and commands for prompting patterns that were written for older models. The `/checkup prompt-audit` spelling runs the same audit.

**You are evaluating a plugin.** Pick `claude plugin eval`, and check git first. The release changed the command to require git 2.31 or later when git is installed. On an older git the run is refused, and the message names the version.

**You operate the gateway.** Pick `load_test_mode`. With this block in the Claude apps gateway config, requests are still built and signed, but they are not sent upstream. Clients get a canned reply. This suits a load test of the deployment, and it is the wrong choice for judging the quality of answers, since no request reaches a model.